A research engineer has Claude Code send helpers off to survey a large codebase. Afterward he scrolls back and copies each helper's conclusion into a notes file by hand.

The `SubagentStop` hook in Claude Code runs when a subagent has finished responding, which is the moment he cares about. Beyond the common input fields, it receives `stop_hook_active`, `agent_id`, `agent_type`, `agent_transcript_path`, and `last_assistant_message`. The last of these contains the text of the subagent's final response. An excerpt of the input looks like this:

```json
{
  "hook_event_name": "SubagentStop",
  "stop_hook_active": false,
  "agent_id": "def456",
  "agent_type": "Explore",
  "agent_transcript_path": "~/.claude/projects/.../abc123/subagents/agent-def456.jsonl",
  "last_assistant_message": "Analysis complete. Found 3 potential issues..."
}
```

His command hook reads the JSON on stdin and appends `last_assistant_message` to the notes. One exception applies on v2.1.271 or later: a subagent running with the `SubagentHandback` tool delivers its report through that tool, so the field holds only closing text, if any.